Season-long match statistics make for bulky tool output in a Ruby app for amateur football coaches. Coaches' questions trigger several API calls, and the developer wants the statistics cached across them.

The tool runner in the Claude Ruby SDK (beta) appends tool results by itself, so the job is to step through turns with `next_message` and stamp `cache_control`, the prompt caching marker, onto each result:

```ruby
loop do
  message = runner.next_message
  break unless message

  last = runner.params[:messages].last

  if last && last[:role] == :user && last[:content].is_a?(Array)
    last[:content].each do |block|
      if block[:type] == :tool_result
        block[:cache_control] = {type: "ephemeral"}
      end
    end
  end

  break if message.stop_reason != :tool_use
end
```

`runner` comes from `client.beta.messages.tool_runner`. The loop has two exits: a nil message, or a stop reason other than `:tool_use`. The role and Array checks come before any block is touched.